`~~CLM` and `~~CRM` are the two connector categories for which the legal plugin in Anthropic's knowledge-work-plugins repository includes no MCP server. A placeholder of this form stands for whatever tool the user connects in the category. The plugin's connector table names Ironclad and Agiloft as options for CLM, and Salesforce and HubSpot as options for CRM.